**Three endpoint fields in a Tunnel OAuth configuration**

A connector that uses an MCP tunnel in Claude Enterprise can sign members in with OAuth. One method for telling Claude where the OAuth endpoints are is a Tunnel OAuth configuration, which has a field for each endpoint. Two sign-in failures trace back to these fields.

| Field | Value when fixing a sign-in failure |
| --- | --- |
| **Authorization endpoint** | A sign-in URL that members' browsers can reach |
| **Token endpoint** | The tunnel hostname of the authorization server's route |
| **Registration endpoint**, if there is one | The same route's tunnel hostname |

*The browser lands on a tunnel address that doesn't load.* Members need a sign-in URL that opens in their browsers. Choose how Claude finds the endpoints, and put that method in place. If the method is a Tunnel OAuth configuration, enter the reachable URL in **Authorization endpoint**.

*The browser sign-in finishes, yet the connector never connects.* Here the usual cause is that Claude can't reach the token endpoint, so the token exchange has to travel through the tunnel:

1. Add a tunnel route for the authorization server.
2. Working with an Owner (an Owner or Primary Owner of the organization), use that route's tunnel hostname in **Token endpoint** and in any **Registration endpoint**.
3. Have someone sign in while you read the proxy's log. It should show the token request coming in and the authorization server answering.

Members have to connect again after these three steps.

On a research preview tunnel, which shows a **Beta** badge or **Beta token** or lacks a **Connect tokens** section, this guidance holds only on release 3.0.0 or later.